Before the quarterly roadmap meeting, Helen, the CTO of an invoicing company, has to judge how much to rely on letting connector users register with their Claude account. She wants to know how stable it is and which agreement covers it.

Signing in with Claude is a Beta Service, which means prerelease software. It is provided under the developer's agreement with Anthropic, such as the Commercial Terms of Service, and under the Service Specific Terms. Endpoints, parameters and behavior can change during the beta, and it might not be suitable for production use. For Helen, whose remote connector has the Verified listing that the option requires, this means planning for her team to revise the sign-in code on the authorization server if the beta changes, and weighing the production warning before she commits.